**The bare `elicitation: {}` capability in Claude Code**

`elicitation: {}` is the bare elicitation declaration that Claude Code sends to some MCP servers as part of its client capabilities. It permits form mode only, in which Claude Code shows a dialog with fields the server defines; it doesn't permit URL mode, which opens a browser link. Claude Code uses it on connections with protocol revision 2025-11-25 or older that don't get the both-modes declaration, such as connections to claude.ai connectors. The both-modes declaration on those older revisions goes to stdio, `sse`, `http`, and `ws` servers in a user's Claude Code MCP configuration (v2.1.287 or later).

```text
elicitation: {}
```